**One call or two? Archiving by thread state (Python SDK)**

Consider two subagent threads to retire in a Claude Managed Agents (beta) session: one is waiting on the client with `requires_action`, and the other is still working. The first takes a single archive call, since that waiting state is treated as idle. The second takes two calls, because a running thread has to be stopped before it can be archived. The stop is a `user.interrupt` event sent through `client.beta.sessions.events.send` in Python:

```python
client.beta.sessions.events.send(
    session.id,
    events=[{"type": "user.interrupt", "session_thread_id": thread.id}],
)
archived = client.beta.sessions.threads.archive(thread.id, session_id=session.id)
print(archived.status, archived.archived_at)
```